On her first morning of a contract, a freelance developer is asked to investigate a behavior inside the library that her client uses to reach the Claude API. She has a fresh clone on her laptop with no dependencies installed and nothing compiled, and she needs it in working order.

The library is the Anthropic SDK for TypeScript, in the repository anthropics/anthropic-sdk-typescript. Its CONTRIBUTING.md sets up the development environment with two commands, run in this order with the `pnpm` package manager:

```sh
$ pnpm install
$ pnpm build
```

Together they install all the required dependencies and build the output files to the `dist/` directory. When both have finished, she finds the built output in `dist/`. She uses `pnpm` because it is the package manager that the repository officially supports for development.